**Q: I assumed Anthropic's 2025 Economic Index was an opinion survey of executives. Is that right?**

No, it was built from usage data. Anthropic's 2025 Economic Index analyzed over 3.5 million anonymized Claude conversations to understand how AI is being used across industries. As summarized in Anthropic's 2026 State of AI Agents report, the findings showed a clear pattern: enterprises were moving beyond experimentation toward systematic deployment. Adoption was uneven, though. Usage was concentrated in the areas where AI capabilities are strongest and where organizational barriers are lowest. The report cited the Index as evidence that the shift of AI agents from pilots to production systems was already underway.